**Choosing an output type by how a rule compares the answer**

When a Claude Approvals rule has to rank a classifier's answer, as in `"repo/change_risk <= medium"`, the output in the classifier's `def.yml` must allow all six operators. Ranked words call for `type: ordinal`, with `values` written from least to greatest. A score calls for `type: numeric`, bounded by whole-number `min` and `max`. If the rule only tests whether the answer equals a word or differs from it, `type: criteria` with a `values` list is enough, since it supports just `=` and `!=`. Claude Approvals is a public beta for Team and Enterprise organizations.

```yaml
outputs:
  breaking: { type: criteria, values: ["yes", "no"] }
```